"Never clear a mandatory label" is the first requirement for a tidy-up tool at a yacht charter firm. Its developer plans to ask the API which label categories are mandatory on Claude projects and skip those.

That lookup doesn't exist. The Admin API for project tags (beta, header `ce-project-tags-2026-10-09`) doesn't say which tag keys, the categories of label, are required on newly created projects. It also won't protect them: an Admin API key with the project tag scopes can remove a required key's value from a project.

The setting lives in claude.ai, where an organization owner makes a tag key required on the tags page at https://claude.ai/admin-settings/tags. The developer therefore asks the owner which keys are required, keeps those names in the tool's own configuration, and has the tool leave them alone.